An energy utility's batch job runs a long meter-data routine through Claude. Some runs stop short more than once, and the developer wants the job to resume them automatically without looping forever.

The routine is a custom Agent Skill, an uploaded folder of instructions and scripts run through the code execution tool. The Claude Messages API returns `pause_turn` as the stop reason when it pauses a long-running Skill operation. A bounded loop handles this. In the Anthropic Python SDK, `response` and `messages` come from the first request:

```python
max_retries = 10

for _ in range(max_retries):
    if response.stop_reason != "pause_turn":
        break

    messages.append({"role": "assistant", "content": response.content})
    response = client.messages.create(
        model="claude-opus-5-6",
        max_tokens=4096,
        container={
            "id": response.container.id,
            "skills": [
                {
                    "type": "custom",
                    "skill_id": "skill_01AbCdEfGhIjKlMnOpQrStUv",
                    "version": "latest",
                }
            ],
        },
        messages=messages,
        tools=[{"type": "code_execution_20250825", "name": "code_execution"}],
    )
```

Each pass appends the paused content unchanged and reuses the container, preserving earlier files. Any other stop reason ends the loop, and the example value of 10 caps the continuations.